At month's end, Tomás, the office manager of a design studio, has five chores waiting: update a freelancer's agreement, see whether a payment went out, deal with a leave request, work out some pay figures and look up an employee's record. He would like to ask for each one in ordinary sentences.

The Deel plugin for Claude covers those five kinds of work. According to Deel's listing in the Claude marketplace, it lets users manage contracts, track payments, handle time-off, run payroll calculations and query their HRIS data (the records in a human resources information system), all in natural language.

This works because the plugin connects Claude to the user's own Deel account. Tomás selects "Add to Claude" on the Deel listing, connects the studio's account and types his requests as plain sentences.